An in-house employment lawyer has just answered the intake questions about a new workplace complaint and wants to know what will now exist on her machine, and where.

She is using the employment-legal plugin from Anthropic's claude-for-legal GitHub repository. Its internal-investigation skill, which `/employment-legal:investigation-open` loads, tells Claude that Step 2 of opening a matter (Mode 1) means creating three files in one folder:

```
~/.claude/plugins/config/claude-for-legal/employment-legal/investigation-[matter-slug]/
  log.yaml
  sources-checklist.yaml
  documents-reviewed.yaml
```

The `[matter-slug]` placeholder is replaced by the matter's slug, its short name. `log.yaml` is the investigation log, `sources-checklist.yaml` is generated from the investigation type, and `documents-reviewed.yaml` tracks document review. The skill warns that any doubt about whether privilege applies should be resolved by the attorney before investigation files are created, because improperly labeled materials can create problems in discovery.